**Q: Building a support bot in Python. Users attach a photo and type a question. Do those go to Claude as two separate messages?**

One user message can carry both. In the Claude API Python SDK, a message's `content` can be a list of content blocks, which are typed dictionaries. Put an image block (`"type": "image"` with a `source`) and a text block (`"type": "text"` with the question) in that list, then pass it to `client.messages.create`. Anthropic's examples place the image block first and the text block second.

```python
import anthropic

client = anthropic.Anthropic()
response = client.messages.create(
    model="claude-opus-5-6",
    max_tokens=16000,
    messages=[{
        "role": "user",
        "content": [
            {"type": "image",
             "source": {"type": "url", "url": "https://example.com/image.png"}},
            {"type": "text", "text": "Which cable is unplugged here?"}
        ]
    }]
)
```